**Checklist: real examples to gather before writing an event handler for Claude Managed Agents**

A handler for session events should be written against real data. The Console session viewer supplies it in two places.

The transcript is grouped by model request and shows thinking, tool calls with their inputs and results, and streaming text. Its **Filter events** box matches on ID, type, tool name or text, and Enter steps from one match to the next. You can copy the transcript or download it as JSON. An active filter also filters the export, so clear the box when you want everything. In the Inspector panel, the Events tab shows raw events in server order with JSON for each, plus a Deltas view for messages that streamed while the page was open. The Session tab adds details, metadata and a cumulative-cost chart against the budget.

Make sure that the handler covers these cases:

- [ ] **A persisted event.** It carries `id`, `type` and `processed_at`, an ISO 8601 timestamp set when the event finishes processing.
- [ ] **A sent event still waiting in the queue.** While earlier events are ahead of it, its `processed_at` is `null`, so timestamp parsing must tolerate that.
- [ ] **An event processed on receipt.** `user.define_outcome`, `user.custom_tool_result` and `user.tool_result` are exceptions to the queueing rule and are echoed back with `processed_at` already filled in.
- [ ] **A preview event.** `event_start` and `event_delta` exist only on the stream and carry only the `id` of the event that they preview.